Eight Claude models will not let a request oblige them to call a tool. In the Fable and Mythos families they are versions 5.1 and 5.2, and in the Opus and Sonnet families they are versions 5.5 and 5.6. The obligation, called forced tool use, is expressed in the Claude API through `tool_choice`, and both of these values draw an HTTP 400 from those models:

```json
{"type": "any"}
```

```json
{"type": "tool", "name": "get_weather"}
```

The error message is `tool_choice: type "tool" and "any" are not supported for this model.`